Shipping `dist/sales-toolkit.zip` as the next version of a Claude Enterprise plugin means opening the file in binary mode and passing the handle inside a list. The plugin must be organization-owned and in a `manual` marketplace, and the Enterprise Admin API key needs `write:plugins`. In the Anthropic Python SDK, the Plugins API call is `client.organization.plugins.versions.create`, and it returns the version:

```python
client = anthropic.Anthropic()

with open("dist/sales-toolkit.zip", "rb") as archive:
    version = client.organization.plugins.versions.create(
        "plugin_01Hq3vX8kZcN2mB7pR4tY9wL",
        files=[archive],
        release_notes="Adds the call-prep command.",
    )

print(f"id: {version.id}")
```